Consider three companies. The first accepted the zero data retention (ZDR) terms and nothing more, so the User profiles guide is the one it follows. The second wants coverage for its own team's work and therefore gets the feature for its internal organization. The third serves Claude to customers of its own, and it follows the setup for offering the feature to those customers, a beta option. The feature is Enterprise Frontier Safeguards (EFS), whose terms the first company hasn't accepted.